# Postmortem: The Test Outcome That Had No Open Call

**Context.** A coding agent uses async tools on the Claude API with `claude-opus-5-6`. Its custom `run_tests` tool takes 4 minutes, and `tools` includes `{"type": "wait_20261101", "name": "wait"}`, which lets Claude wait for a result.

**Intended flow.** The exchange takes three requests. The first carries the user's task, and Claude calls `run_tests`. The second goes out right away with a running result, and Claude says that the tests are running and calls `wait` with `"input": {}`. The application holds that `wait` call unanswered until the tests finish. The third request then answers `wait` and adds a second `run_tests` result, the late result.

**Defect.** The loop built its second request with this block:

```json
{
  "type": "tool_result",
  "tool_use_id": "toolu_01",
  "content": "Started job 12. The tests are still running."
}
```

**Cause.** A block with neither `status` nor `is_error` means `completed`. Because this was the call's first result, it was final despite its text, and `toolu_01` could accept no late result. Of the three `status` values, only `running` leaves a call open. Both `completed` and `failed` (the same as `is_error: true`) end it.

**Fix.** The first result now includes `"status": "running"`. Once the tests are done, a single `user` message answers the wait call `toolu_02` and closes `toolu_01`:

```json
{
  "role": "user",
  "content": [
    { "type": "tool_result", "tool_use_id": "toolu_02", "content": "A result arrived." },
    {
      "type": "tool_result",
      "tool_use_id": "toolu_01",
      "content": "227 passed, 1 failed: test_login"
    }
  ]
}
```

Omitting `status` is correct on this last block, since it is meant to be the final result.